Owen trains new hires at a software reseller and is writing a one-page handout on the Claude add-on the sales team uses with its customer records. He needs a correct count of what comes in the package.

The add-on is Windsor.ai for CRM, a plugin in the Claude marketplace, and it bundles seven skills, four slash commands and one agent. The skills, each covering a kind of task or a particular customer relationship management (CRM) system, are `crm-get-started`, `crm-insights`, `crm-manage`, `gohighlevel`, `hubspot`, `pipedrive` and `salesforce`. The slash commands, whose names begin with a slash, are `/duplicate-contacts`, `/new-leads`, `/pipeline-report` and `/weekly-crm-summary`. The single agent, `crm-analyst`, is meant for multi-step work. Owen can group his handout under those three headings with counts of seven, four and one.